**When I read a local session's transcript through the Compliance API, I expect the earliest messages to come first unless I change something. Is that right, and which endpoint does it?**

Yes, the default order is oldest-first. Anthropic's Compliance API reads a transcript through the messages endpoint:

```
GET /v1/compliance/apps/sessions/local/{local_session_id}/messages
```

Each request targets one local session, identified by `{local_session_id}` in the path. By default the transcript starts with the earliest messages and moves forward in time. Note the `/messages` suffix: the same path without it retrieves the local session itself, while the version with it reads the transcript. A local session is one that a user ran on their own computer in a Claude app while signed in with their organization account.